**Someone told me Jamf got its performance review tool out of Claude Cowork in under an hour. True, and who said so?**

That matches the account of Matt Benyo, Director of AI Initiatives at Jamf, who put the time at 45 minutes. He was describing a skill that turns Jamf's complex performance review spreadsheet, with seven competency facets and branching logic by level and role, into a guided, interactive experience. In his words: "What would have required a team of engineers building a custom React app, Claude Cowork delivered in 45 minutes. And it's more adaptive than anything we would have built." The quotation appears in Anthropic's guide "Deploying Claude across your organization."